**Our eval suite has a bunch of slices, and running everything each round is expensive. I figured I'd just climb on the biggest one. Is there a better rule?**

Size isn't the criterion. When you can choose an eval or slice for hill-climbing a Claude-powered app (editing, re-running and repeating), take the one with the most signal per token. It has three properties:

- The mechanism you're tuning drives the score: disabling it makes the score fall.
- Run-to-run variance stays low at small rep counts, so a win can be told apart from noise.
- The mechanism is inspectable, meaning you can see why a variant won, for example through a tool-call trace or an artifact the agent wrote and reused.